**Where later messages and drafts go in the VS Code panel**

Messages that came after the point you rewound to end up in an archived copy, and the session carries on in the tab you were already using. A draft you are writing also stays put when you press Up, with no earlier prompt swapped in. Both behaviors belong to the new look of the Claude Code VS Code extension and were introduced on December 7, 2026, in release 2.1.339.